**Moving a browser agent to Google Cloud or Microsoft Foundry**

*My prototype calls the Claude API. The company wants it on Google Cloud, or maybe Foundry. Is that supported, and what do I change?*

Both are supported. The browser and computer toolsets in Anthropic's Python and TypeScript SDKs are in beta on each of these platforms:

- Claude API
- Amazon Bedrock
- Claude Platform on AWS
- Claude Models on Google Cloud (Anthropic managed)
- Claude Models on Google Cloud (Google managed)
- Microsoft Foundry

Swap the client to make the move. Where your prototype builds the Claude API client, such as `Anthropic()` in Python or `new Anthropic()` in TypeScript, create the target platform's SDK client instead. Each platform's documentation page shows its client.